**Design Note: How Trust Grows Between People and an Agent**

**Context.** A team that adds an AI agent must decide how much the agent may do and when that scope widens. This note records the approach recommended in Claude Academy's course on building effective human-agent teams.

**Decision 1: begin with a single job that everyone can see.** The agent gets one visible job first. A morning briefing shared to the entire team is a great candidate. During the first few days a person reviews the briefing and tells the agent how effective it was.

**Decision 2: attach a rubric to every task.** A rubric states what "passing" looks like. The team supplies one for each task it asks the agent to do, which gives the agent a check that it can use. Building such checks scales trust between humans and agents the most quickly. A team might decide, for example, that its briefing passes when it lists the previous day's decisions and names an owner for each open item.

**Decision 3: widen scope a step at a time, per kind of task.** After the agent has handled one kind of task well several times in a row, the team widens what it may do on that task. Two limits follow. One good result is not enough, because the condition is several in a row. And the wider scope applies to the kind of task that was handled well: a run of good briefings extends what the agent may do with briefings, while other kinds of task build their own record.

**Rationale.** Claude Academy notes that most practices for human-agent teams were healthy team habits long before agents arrived, and that agents make skipping them costlier.